An organization whose log has not been created yet gets the same answer from the Access Transparency transparency log endpoints (beta) as a nonexistent organization or one beyond the key's scope, and this sameness is deliberate. That answer also covers a requested position that is not available, a request sent without any key, and a key of some type other than a Compliance Access Key or Console Admin API key. In all of these situations the Compliance API responds with `404`.